**What a reader finds in the generated roadmap view**

Counts come first: how many items are in progress, completed this period and at risk. The items follow, grouped by timeframe or quarter unless the user prefers theme or goal, each with its name, one-line description, status indicator, target timeframe or date, owner and key dependencies. Next are blocked or at-risk items, cross-team dependencies and items nearing hard deadlines. A summary of changes appears when an existing roadmap is being updated. This layout is the roadmap summary specified by the roadmap-update skill in Anthropic's Product Management plugin.